A very large pile of registered clients on an authorization server is a risk for remote MCP servers that get heavy traffic from the Claude connector directory. It comes from Claude creating a new client registration each time a fresh connection is made under Dynamic Client Registration (DCR). The remedy is an authentication type that makes no registration call at all. Two qualify and are preferred for high-traffic servers: Client ID Metadata Document (CIMD) and Anthropic-held client credentials (`oauth_anthropic_creds`).